`list_sessions` is the TestDino tool for discovering exploratory testing sessions. According to the testdino-sessions skill in the TestDino plugin (anthropics/claude-plugins-community), it can find sessions by six attributes: state, status, session type, assignee, release or tags. State and status appear as separate items in that list. In the skill's preferred flow, `list_sessions` comes before `get_session`, which inspects one session in detail.